**Q: I've always capped extended thinking with a token budget. On Claude Opus 4.7 the Claude API now rejects that. What's the replacement?**

Switch to adaptive thinking. The budget form, `thinking: {type: "enabled", budget_tokens: N}`, has been removed from Claude Opus 5.6, Claude Sonnet 5.6, Claude Opus 5.5, Claude Opus 5, Fable 5, 5.1 and 5.2, Opus 4.8 and Opus 4.7, and each of them answers it with an HTTP 400. Changing the budget number won't help, because the form itself is unsupported.

This request fragment fails on those models:

```json
"thinking": {"type": "enabled", "budget_tokens": 4000}
```

Send this one instead:

```json
"thinking": {"type": "adaptive"}
```